When a problem returns after an investigation concluded and a fix was put in place, two explanations are open: the root cause identified earlier was mistaken, or the corrective action was never truly carried out. Each deserves to be stated, and the previous 8D (the earlier problem-solving report) deserves a reading before another is proposed. A nonconformance report signals this situation with the value `recurrence_prior_capa_failed`, which the root-cause-capa skill in Anthropic's Claude for Manufacturing plugin ranks as its highest-signal input on recurrence.